Procurement at a rail freight company sends a developer a form with a single line for "Claude oversight tooling" and asks which option to enter. The security lead wants requests screened as they happen, and the legal team wants to read records later. The form assumes that one choice covers both.

Claude Enterprise organizations have two features for this same audience of security, legal, and compliance teams, and they differ in when they act. Inference hooks act inline, before inference runs: Anthropic calls the company's AI security server, an HTTPS service run by the company or its vendor, which allows or denies each governed request. The Compliance API acts after the fact: the company calls Anthropic's API to retrieve records for audit and export. The developer enters both, with Inference hooks for the security lead's moment and the Compliance API for the legal team's.